# Handoff memo: manifests for calling the Claude API from our EKS cluster

To the application team: your pods will reach the Claude API through Workload Identity Federation (WIF). Kubernetes projects an OIDC-compatible token into each pod, and the Anthropic SDK reads it from a file, the same mechanism as WIF on Kubernetes generally. On top of the usual WIF prerequisites, this route needs a cluster with an IAM OIDC provider enabled (ours has one) and `kubectl` access (you have it).

We created the ServiceAccount:

```yaml
apiVersion: v1
kind: ServiceAccount
metadata:
  name: inference-worker
  namespace: inference
  annotations:
    eks.amazonaws.com/role-arn: arn:aws:iam::123456789012:role/inference-worker
```

The annotation makes the EKS pod identity webhook project a token for AWS automatically. It does not produce the Anthropic token, so your Pod spec has to request that one:

```yaml
spec:
  serviceAccountName: inference-worker
  volumes:
    - name: anthropic-token
      projected:
        sources:
          - serviceAccountToken:
              audience: https://api.anthropic.com
              expirationSeconds: 600
              path: token
  containers:
    - name: app
      image: your-registry/inference-worker:latest
      env:
        - name: ANTHROPIC_IDENTITY_TOKEN_FILE
          value: /var/run/secrets/anthropic.com/token
        - name: ANTHROPIC_FEDERATION_RULE_ID
          value: fdrl_...
        - name: ANTHROPIC_ORGANIZATION_ID
          value: 00000000-0000-0000-0000-000000000000
        - name: ANTHROPIC_SERVICE_ACCOUNT_ID
          value: svac_...
        - name: ANTHROPIC_WORKSPACE_ID
          value: wrkspc_...
      volumeMounts:
        - name: anthropic-token
          mountPath: /var/run/secrets/anthropic.com
          readOnly: true
```

The file location is `mountPath` joined with the projection's `path`, which gives `/var/run/secrets/anthropic.com/token`. Keep `ANTHROPIC_IDENTITY_TOKEN_FILE` set to that value, and keep the mount read-only.

Replace the four placeholder IDs with real ones. The federation rule ID starts with `fdrl_`, the Anthropic service account ID with `svac_`, and the workspace ID with `wrkspc_`, while the organization ID is a UUID. `ANTHROPIC_WORKSPACE_ID` is required whenever the federation rule covers multiple workspaces.